Sales figures from Kwame's analytics service reach users as long blocks of numbers in an AI chat. People copy them into a spreadsheet to draw a graph, and he wishes they could see and work with a chart right in the conversation.

Since his service is a Model Context Protocol (MCP) server, the MCP Apps extension fits. MCP Apps provides interactive UI elements, such as charts, forms and video players, rendered inline within conversations. It sits outside the core protocol as an optional extension, so it is opt-in and depends on explicit support from both ends. Under MCP specification version 2026-07-28, Kwame's server declares the capability in its `server/discover` result, and the client, meaning the connector within the chat application, declares it on each request. Server support alone is not enough.